**Glossary: container and skill terms in the Anthropic Go SDK**

These terms apply to Claude Messages API requests built with `anthropic.MessageNewParams`.

**`Container`.** A request field of type `anthropic.MessageCreateParamsContainerUnion`. Being a union, it is filled through one of two variants, `OfContainers` or `OfString`.

**`OfContainers`.** The variant that loads Agent Skills. It holds an `*anthropic.ContainerParams`. When a later request reuses a container that runs skills, the container's id is set as `ID` on this value, beside the same `Skills`.

**`OfString`.** The variant for a bare container id, used when no skills are involved. Two occasions for it are continuing a turn that stopped with `pause_turn` and keeping files across requests.

```go
Container: anthropic.MessageCreateParamsContainerUnion{OfString: anthropic.String(id)},
```

**`SkillParams`.** A reference to one skill by type, id and version. Anthropic's skill for building presentations has the id `"pptx"`. Keeping the references in a slice variable lets later requests on the same container reuse them.

```go
skills := []anthropic.SkillParams{
    {Type: anthropic.SkillParamsTypeAnthropic, SkillID: "pptx", Version: anthropic.String("latest")},
}
```

**`Tools`.** The list of tools for the request. Skills are not entries in it, since they load through `Container`. Skills do need a code execution tool, however, so a skills request fills both fields:

```go
Container: anthropic.MessageCreateParamsContainerUnion{
    OfContainers: &anthropic.ContainerParams{Skills: skills},
},
Tools: []anthropic.ToolUnionParam{
    {OfCodeExecutionTool20260521: &anthropic.CodeExecutionTool20260521Param{}},
},
```

**Reused container id.** Its place is decided by one question: does the request use skills? If so, it goes in `OfContainers.ID`. If not, it goes in `OfString`.